The tool set of a Claude API request is the group of tools, each with a name, description and input schema, that Claude can choose from. Anthropic advises limiting how many tools are in it and keeping it focused, because too many tools can confuse the model. A travel assistant that answers questions about flights and weather, for example, is better served by the few tools those questions need than by every function in the company's codebase.